# Glossary: five terms you meet when leaving Claude Fable 5

These Messages API terms come up in the move from `claude-fable-5` to `claude-fable-5-2`.

**Executor and advisor.** The advisor tool, in beta, pairs the model doing the work (the executor) with a second model that advises it. An executor running Claude Fable 5.2 or Claude Mythos 5.2 takes only `claude-fable-5-2` or `claude-mythos-5-2` as the advisor's `model`. Claude Fable 5 and Claude Opus 5.5 were valid advisors for a Claude Fable 5 executor, but behind a Claude Fable 5.2 executor they produce a 400 error.

**Computer use toolset.** `computer_toolset_20260801` replaces the `computer_20251124` tool. Claude Fable 5.2 and Claude Mythos 5.2 answer the older tool with a 400 error everywhere except Amazon Bedrock, and the agent loop needs updating for the toolset.

**Per-message effort.** Effort controls how deeply the model thinks. A per-message effort `role: "system"` message adjusts it partway through a Claude Fable 5.2 conversation and preserves prompt cache hits. The feature is in beta and limited to certain platforms. Where it is offered, it takes the place of editing `output_config.effort` between requests.

**`prefix_mismatch_behavior`.** This setting decides what happens when a `thinking` block comes back after the `system` prompt, `tools`, or messages before it have changed. The default, `"error"`, returns a 400 error. The alternative, `"drop_block"`, requires the `thinking-binding-controls-2026-08-01` beta header and discards the affected blocks. It is a stopgap while you fix the edits, because dropped blocks can raise output tokens.

**Refusal.** A Claude Fable 5.2 response can end with `stop_reason: "refusal"`, and your code should then read `stop_details.category`. The option `fallbacks: "default"` is worth considering alongside that handling. It is in beta on the Claude API and on Claude Models on Google Cloud (Anthropic managed).